A Code session halted by the organization's token limit no longer had to be resumed by hand in third-party (3P) deployments after Claude Desktop v20.10192.0, released 2026-12-29. If the limit reset within 24 hours, the session picked up again on its own. To make this behavior something each user had to switch on, the administrator put `autoContinueAtUsageLimit` with the value `false` in the managed settings of Claude Code.